The board-minutes skill in Anthropic's corporate-legal plugin (claude-for-legal repository) has Claude extract four things from a meeting's agenda and slides. These are the agenda items in order, any resolutions proposed, any exhibits referenced, and any votes expected. Exhibits here means documents such as management presentations, financial reports, legal memos and valuations. To find proposed resolutions, Claude is told to look for board approval language: "approve," "authorize," "ratify," "adopt" and "elect."